Unsplash, as a plugin in the Claude marketplace, lists retrieval tools alongside its search, collection management and bookmark tools. The retrieval group consists of `get_collection`, `get_assets_from_collection`, `get_featured_collections`, `get_related_collections`, `get_user_collections` and `get_current_user`. Five of the six names refer to collections, while `get_current_user` refers to the current user. The plugin as a whole is for finding and using high-quality, free images from Unsplash.